**Four mistaken beliefs about thinking tokens in Claude tool conversations**

Developers who combine thinking with tool use on the Claude API often misjudge what occupies the context window, which is all the text the model can reference, its own response included.

*"Only my input uses up the window."* In the opening turn, the tools configuration and user message go in, and a thinking block, a text response and a tool use request come out. All five count toward the window, and the three output components are billed as output tokens.

*"A model that strips thinking never carries it forward."* Claude Haiku 4.5 strips previous thinking blocks, yet a tool call creates an exception. The thinking that came with the tool request is part of the input when the tool result is sent, and it counts until the next user turn.

*"I have to delete old thinking myself."* When the tool use cycle has finished and a new `user` turn starts, that thinking is no longer required in context. On a stripping model such as Claude Haiku 4.5, pass it back and the API drops it automatically. On a model that keeps previous thinking blocks, such as Claude Sonnet 4.6 or Claude Opus 4.5, it remains unless you remove it with thinking block clearing.

*"Once old thinking is dropped, thinking costs no space."* A fresh `user` turn outside the tool cycle leads Claude Haiku 4.5 to write a new thinking block, and that block in the current `assistant` turn counts. Only the earlier thinking tokens stop counting. Prior messages, text responses, tool use requests and tool results all still take up room.